**Too much to read, and still more to type**

Ravi runs a weekly deal meeting for a telecom sales team. The risk explanations are long paragraphs that eat up meeting time, and he still writes the summary around the numbers himself on Sunday night.

Two phrases in a Claude Cowork pipeline review prompt address both problems:

```
Flag the at-risk deals and say why in one line each, then write the manager-ready review doc for our Monday pipeline meeting.
```

"Say why in one line each" sets a length limit per item. It keeps the at-risk section scannable, so meeting time goes to the deals that need it rather than to reading. "Manager-ready review doc" asks for the write-up alongside the data, which tells Cowork to write the narrative around the scores, the part Ravi used to type up.